**Q: Do I need a separate mutation in TRES Finance for impairment write-downs? I figured mark-to-market and impairments had different endpoints.**

They share one. The tres-cost-basis skill in the TRES Finance plugin for Claude Code creates both with `createReevaluation`, which takes a list of `ReevaluationObjectType` objects and returns `reevaluationIds`. Each object holds `unitPrice`, `timestamp`, `assetClassId`, `currency` and `isImpairment`. Setting `isImpairment: false` gives a standard mark-to-market reevaluation, and `isImpairment: true` gives an impairment write-down. The skill tells Claude to always confirm with the user first.

```graphql
mutation CreateReevaluation($reevaluations: [ReevaluationObjectType]!) {
  createReevaluation(reevaluations: $reevaluations) {
    reevaluationIds
  }
}
```

```json
{
  "reevaluations": [
    {
      "unitPrice": "45000.00",
      "timestamp": "2024-12-31T23:59:59Z",
      "assetClassId": 1,
      "currency": "USD",
      "isImpairment": false
    }
  ]
}
```